Which key a Claude Platform request needs depends on the API it goes to. For managing an organization or reporting on it, the secret to create and send with every request is an Admin API key. For Messages, Files, Managed Agents, and the other APIs that call Claude, the secret is created and sent with every request too, but it is the other of the two kinds: a Developer API key.